A `lapsed` activity in the Activity Feed of Anthropic's Compliance API tells you that a Security posture attestation no longer matches what it was saved against: either the check result or the control's current value differs. That current value can change while every setting stays the same, for example when Anthropic rewords it. The activity's `status` is the value that ended, which may be `completed`, `accepted_risk`, or `control_failed`. The activity can come later than the change that caused it.